Whether a board consent is drafted against a specific matter or against general practice context depends on the `Enabled` value under `## Matter workspaces` in the practice-level CLAUDE.md of Anthropic's corporate-legal plugin. In-house users have `✗` by default, meaning only practice-level context is used. With workspaces switched on and no active matter, the user is asked which matter applies and offered two replies: run `/corporate-legal:matter-workspace switch <slug>` or say `practice-level`. These are instructions that the written-consent skill, in the anthropics/claude-for-legal repository, gives to Claude.